**My Inference hooks endpoint returns 403 when a prompt violates policy. That's the normal way to say no, right?**

Not in this protocol. For Inference hooks, available to Claude Enterprise organizations, an error status from your AI security server is a webhook failure and is never read as a deny. Only HTTP 200 with a parseable verdict counts as a decision. An `action` value outside `allow` and `deny`, such as `"block"`, is a webhook failure as well.

After a failure, your organization's failure handling setting takes over, and it determines whether the request is blocked or proceeds without inspection. Your 403 could therefore let the prompt through. Respond with status 200 and this body:

```json
{
  "action": "deny",
  "deny_reason": "This request is not allowed by your organization's policy."
}
```